A customer who pays for Claude API usage in a developer's product can unlink the app without Anthropic telling the developer, which leaves it to the developer to check each customer's link status. The developer's side can end things too: through the Claude Console, where an Admin of the developer's organization unlinks the customer, or through an API call from the back end. Less common endings also exist, but these three are the usual ways a connection ends in Linked billing (beta).